**Organization settings that block ultrareview**

Ultrareview (`/code-review ultra`), the research preview cloud code review in Claude Code, can't run when your organization has any of these compliance settings:

* Zero Data Retention enabled
* The HIPAA configuration applied to Claude Code and Cowork
* Customer-managed encryption keys (CMEK) in use

A fourth setting also stops it. While the organization has **Allow self-hosted environments** turned on, Claude Code refuses to start ultrareview.